**Controlling which connectors Claude Code can use**

Restricting Claude Code's connectors involves two places, since connectors delivered by the desktop app bypass the approved list and are limited through organization connector settings. For the others, Anthropic's November 23, 2026 guide to securing coding agents describes a baseline and a locked level. At baseline, admins publish an approved list and developers may extend it, using the setting `allowedMcpServers`. When developer additions should be disregarded and the admin's list alone should apply, the setting to use is `allowManagedMcpServersOnly`.